A two-person team that builds a board-game rules assistant has loaded yesterday's database copy, started only the server, and re-archived an agent that had reappeared. The rest of the system is still down.

For self-hosted Claude Managed Agents on Docker Compose, finishing the restore takes two moves. First, start any workers that were stopped. Then bring up the sandboxes along with the rest of the stack:

```bash
docker compose up --build -d
```

Where the command runs matters. It belongs in the first terminal, where `docker compose up --build -d cma-server` was run earlier. The second terminal is the one pointed at the server as a client, and `docker compose` there would pass the client's variables to the server.

Starting the sandboxes permanently deletes the `/workspace` files of sessions created since the backup, even with idle cleanup off, so the team copies the files it wants first.